A home-renovation estimator company has two Anthropic organizations, and nobody remembers which one's ID the cloud engineer put on the Google Cloud KMS key. The admin would like to settle this before submitting anything.

The dialog box for adding a customer-managed encryption key (CMEK) gives her the answer. On Claude Platform and on Claude Enterprise alike, it displays an **Organization label**, the label the key must carry. Its form is `anthropic-org-<ORGANIZATION_UUID>` set to `true`, with the organization ID in lowercase.

She compares the displayed label with the labels on the key. If it's present, she pastes the key's full resource name into **Key resource name** and clicks **Add**. The name has this format:

```text
projects/<your-project-id>/locations/<region>/keyRings/<your-keyring-name>/cryptoKeys/<your-key-name>
```

A key without the label fails verification. On Claude Enterprise, adding the key can't be undone.